**I sent `!restart` to Claude Tag in Slack after a denial and it got denied again. Did I do the steps in the wrong order?**

Likely so, if the denied message was still there. The new Claude Tag session rereads the messages that remain in Slack, so your Claude Enterprise organization's AI security server, which returns allow or deny verdicts through Inference hooks, receives the same content again.

Clean up first: edit the denied message, or delete it if it's a reply. Only then send the command, with nothing else in the message:

```
@Claude !restart
```

Post it where Claude was answering, which means either in that thread or at the top level of the channel.